The prompt caching read price is a share of a Claude model's base input price, and the share differs by model. It is 2.5% on Claude Fable 5.2, Claude Mythos 5.2, Claude Fable 5.1 and Claude Mythos 5.1. It is 5% on Claude Opus 5.6, Claude Opus 5.5, Claude Sonnet 5.6 and Claude Sonnet 5.5. Other models, Claude Opus 4.6 among them, charge 10%.